The "AI Showcase" is a monthly session in which pilot teams highlight their projects, suggested by Anthropic's Enterprise AI Transformation Guide for Retail as an example of structured cross-functional learning. The guide says these sessions should include live demonstrations of AI capabilities in customer interactions or merchandising processes, before-and-after comparisons of productivity or conversion metrics, and open discussion of the brand consistency, customer privacy and quality control approaches discovered during implementation. It pairs this with advice to design pilots that reveal possibilities beyond their immediate scope.